Doubling the standard token price buys up to 2.5x higher output tokens per second on selected Claude models. Claude Opus 5.5 and Opus 5.6 go to $8 input and $40 output per million tokens, Claude Fable 5.2 and Mythos 5.2 to $16 and $80, and Claude Opus 5 to $10 and $50. The feature is fast mode, in research preview for Claude Opus 5. A request with over 200k input tokens pays the same rates as a short one, since they apply to the whole context window.